A grants officer at a foundation has watched field staff drop new tools once a trial period ends. Reading about AI in humanitarian work, she asks whether any frontline team wanted to keep one. In Anthropic's customer story on the International Rescue Committee (IRC), the Burkina Faso teams did. They had piloted offline health dashboards built with Claude Enterprise, and the story says they have no intention of stopping. Kristy Crabtree, the IRC's global lead of technology for programs, put it this way: "The teams were clear that the pilot will conclude, but they want to keep going." She gave the reason as well: "They can no longer do without the insights these analyses provide." Those analyses included multi-month trends, which caught a February 2026 spike in respiratory infections.